**Cancelling `EnvironmentWorker` in Python, TypeScript and Go**

`EnvironmentWorker` cancellation follows each SDK language's own mechanism in self-hosted Claude Managed Agents. Python code cancels the task running `run()` or `handle_item()`, TypeScript code aborts the `signal`, and Go code cancels the context. The worker has no built-in signal handlers, so a per-session container entrypoint connects SIGTERM and SIGINT to that mechanism, which lets a stopped container upload its memory changes. In Python, inside the async entrypoint:

```python
task = asyncio.create_task(EnvironmentWorker(client, workdir="/workspace").handle_item())
loop = asyncio.get_running_loop()
for signum in (signal.SIGINT, signal.SIGTERM):
    loop.add_signal_handler(signum, task.cancel)
with contextlib.suppress(asyncio.CancelledError):
    await task
```